# Code review: archiving a vault credential on Claude Platform on AWS

A pull request adds a shell command that should archive a vault credential through the Claude API's beta endpoint on Claude Platform on AWS. The submitted version:

```bash
curl https://api.anthropic.com/v1/vaults/$VAULT_ID/credentials/$CREDENTIAL_ID/archive \
    -X POST \
    -H "Authorization: Bearer $ANTHROPIC_API_KEY"
```

**Comment 1: host.** This URL points at `api.anthropic.com`. Claude Platform on AWS uses the regional host `aws-external-anthropic.$AWS_REGION.api.aws`, followed by the same path.

**Comment 2: authentication.** The bearer API key comes from the `api.anthropic.com` form of the call. Anthropic's AWS example signs the request with AWS SigV4 instead: `--aws-sigv4` names the region and `aws-external-anthropic`, `--user` passes the access key ID and secret access key, and the `x-amz-security-token` header carries the session token.

**Comment 3: Anthropic headers.** The endpoint lists `anthropic-version` (string), `anthropic-beta` (array of AnthropicBeta values) and `anthropic-workspace-id` (string), each as optional. The draft sends none of them. The endpoint is in beta, and Anthropic's examples send `managed-agents-2026-04-01` as the beta value and `2026-10-21` as the version. The AWS example also supplies the workspace ID header. Please match it.

The revised command:

```bash
curl https://aws-external-anthropic.$AWS_REGION.api.aws/v1/vaults/$VAULT_ID/credentials/$CREDENTIAL_ID/archive \
    -X POST \
    -H 'anthropic-version: 2026-10-21' \
    -H 'anthropic-beta: managed-agents-2026-04-01' \
    --aws-sigv4 "aws:amz:$AWS_REGION:aws-external-anthropic" \
    --user "$AWS_ACCESS_KEY_ID:$AWS_SECRET_ACCESS_KEY" \
    -H "x-amz-security-token: $AWS_SESSION_TOKEN" \
    -H "anthropic-workspace-id: $ANTHROPIC_AWS_WORKSPACE_ID"
```